**Writing an MCP server with tasks. What do I send back for `tasks/cancel`? The cancelled task object?**

No task object. Under SEP-2663, the MCP Tasks Extension created 2026-04-27, your server MUST acknowledge `tasks/cancel` with an empty result. In TypeScript the type is simply:

```typescript
type CancelTaskResult = Result; // empty acknowledgement
```

One field is still required on it. `resultType`, the discriminator that tells clients which result shape they received, MUST be `"complete"`, because this acknowledgement is the standard result shape for `tasks/cancel`. When the `taskId` in the request doesn't match any task you know about, the server SHOULD answer with a JSON-RPC error in place of the acknowledgement. That is a recommendation (SHOULD), whereas the empty ack and the `resultType` value are hard requirements (MUST).